**`group`, `group_type`, `include_inherited` and `source` for rate limits**

`group`, which has a `display_name`, was added to rate limits in version 1.7.0 (2026-09-18) of the Anthropic Python SDK, and that same version deprecated `group_type`. The names `include_inherited` and `source` apply to workspace rate limits, and they were added in version 1.9.0 (2026-09-28).